Teams reaching Claude through Microsoft Foundry, Claude Platform on AWS, Amazon Bedrock, Amazon Bedrock (bedrock-runtime), or either variant of Claude Models on Google Cloud (Anthropic managed or Google managed) can lower the cost of retrying a refused request on another model, as can those calling the Claude API directly. On every one of these platforms the capability has beta status and applies to the Messages API. It goes by the name fallback credit.